**Checking a request before attaching a schema**

An existing Claude request may already cite documents, prefill the reply, or search the web, and each matters when a schema is added. Citations turn the request into a 400 error, because mixing citation blocks into text can't be reconciled with a strict JSON schema. A prefilled response isn't allowed either. Web search still works, though the JSON comes back without citations. These limits belong to JSON outputs, the structured outputs feature set through `output_config.format`.